**Q: How do I get our two internal plugins pre-installed in Claude Code on every laptop without asking people to do it themselves?**

Set two keys together in managed settings, the policy file or server-delivered policy that every machine in your organization reads. `extraKnownMarketplaces` registers your marketplace (the catalog Claude Code fetches plugins from) on each machine. `enabledPlugins` names the plugins to install and enable from that catalog.

```json
{
  "extraKnownMarketplaces": {
    "your-marketplace": {
      "source": { "source": "github", "repo": "your-org/your-marketplace" }
    }
  },
  "enabledPlugins": {
    "code-formatter@your-marketplace": true,
    "deploy-helper@your-marketplace": true
  }
}
```

The first key tells Claude Code where the catalog lives, and the second tells it what to take from it, so an internal marketplace needs both.